**Giving the worker a chance to finish its memory work**

Changed memory files need uploading, and memory store directories need removing, when a self-hosted Claude Managed Agents sandbox (beta) is stopped during a session. A Python `EnvironmentWorker` gets to do both if the stop signal cancels its task, so the entrypoint routes `signal.SIGINT` and `signal.SIGTERM` to `task.cancel`:

```python
worker = EnvironmentWorker(client, workdir="/workspace")
task = asyncio.create_task(worker.handle_item())
loop = asyncio.get_running_loop()
loop.add_signal_handler(signal.SIGINT, task.cancel)
loop.add_signal_handler(signal.SIGTERM, task.cancel)
with contextlib.suppress(asyncio.CancelledError):
    await task
```

Here `client` is an `AsyncAnthropic` client.